**knowledge-synthesis skill: small result sets**

The knowledge-synthesis skill in Anthropic's enterprise-search plugin (knowledge-work-plugins repository) treats 1-5 search results as a small result set. For this size it tells Claude that no summarization is needed and to give the user everything, presenting each result with context. The template is:

```
[Direct answer synthesized from results]

[Detail from source 1]
[Detail from source 2]

Sources: [full attribution]
```